A grants officer at a nonprofit gets review notes such as "looks fine" or "seems off" on a funding report and cannot tell what evidence sits behind them. He has been reopening each spreadsheet himself.

A Claude Code dynamic workflow (a script Claude writes to coordinate subagents) can require a fixed verdict format. In the Claude Cookbook fact-check workflow, one verifier agent per claim reads the source documents and returns one of three verdicts as structured output:

- "confirmed" when a source directly supports the claim, with the supporting line quoted
- "contradicted" when a source conflicts with it, with the conflicting line quoted and the correct figure stated
- "unverifiable" when no source covers it

Verifiers must quote the exact lines they relied on. The officer writes these rules into the verify stage of his prompt, so each verdict arrives with evidence he can check.